Spending more on cost or latency can buy better performance when a task is spread across multiple LLMs (large language models). The Claude Cookbook shows three simple patterns that make this trade in "Basic workflows," dated December 2024. A related design gives generation to one LLM and evaluation to another, joined in a feedback loop; the recipe for it, from the same month, is "Evaluator optimizer."